**Which runner, which environment, whose secret**

Aiko operates a fleet of machines for Claude Code cloud sessions. While debugging a wrapper script, she wants to see which runner launched a session and who created the secret that runner registered with.

A Claude Code self-hosted environment (public beta on Team and Enterprise plans) puts this in the nested `act` claim of the session token, `CLAUDE_CODE_SESSION_ACCESS_TOKEN`. Beneath the creator at `act.sub` there are three levels:

- `act.act` is the runner that spawned the session, and `act.act.sub` is `ccr:runner:<runner_id>`.
- `act.act.act` is the environment, and `act.act.act.sub` is `ccr:pool:<pool_id>`.
- `act.act.act.act` is the identity that created the environment secret the runner registered with. The chain ends there.

Wrapper scripts run inside the session before Claude starts. Hers prints the levels with `decode-token`, which checks only the signature and expiry:

```bash
"$CLAUDE_RUNNER_CLAUDE_BIN" self-hosted-runner decode-token \
  | jq '.act.act.sub, .act.act.act.sub, .act.act.act.act'
```